An integration engineer at a retail chain syncs claude.ai chat metadata into an internal reporting tool. Her scheduler fires a separate request series for each group of employees, every one with its own "changed since" timestamp, and the number of series grows with each hiring round.

The Claude API's compliance endpoints offer a simpler pattern on `GET /v1/compliance/apps/chats`. She omits `user_ids[]`, sets `order_by=updated_at`, and pages forward with `after_id`, a cursor that takes the `last_id` value from the most recent response.

```http
GET /v1/compliance/apps/chats?order_by=updated_at&after_id=<last_id>
```

This returns the same chats across the whole organization in a single request stream. It also replaces her current approach, since `user_ids[]` combined with an `updated_at.*` filter is deprecated and is rejected with HTTP 400 after 2026-09-22. A renamed chat is not guaranteed to come back in this stream.